**Is there anything in the Claude marketplace for working with Zoho Billing data by just typing what I want?**

Yes. The Claude marketplace lists a connector called Zoho Billing. Its listing describes it this way: "Zoho Billing MCP Server lets AI assistants access and manage billing and subscription data using natural language." In practice, that description means an AI assistant takes a request written in ordinary words and works with the billing and subscription data through the connector. Both access and management are part of the listing's claim, so it is presented as more than a viewer. The marketplace page carries an "Add to Claude" link.